A test-coverage report for a trivia-night question writer flags three branches that never run. One waits for a closing marker at the end of Claude's streamed reply. The other two check the response for signs of a failure or a cut-off answer. The code dates from the first release of the Claude API, `2023-01-01`, though the app has since moved to `2023-06-01`.

All three branches look for things that Claude API version `2023-06-01` removed. As part of its new format for streaming server-sent events (SSE), that version dropped the unnecessary `data: [DONE]` event. It also removed the legacy `exception` and `truncated` values from responses.

With `anthropic-version: 2023-06-01`, the developer can delete the `data: [DONE]` check and both field checks. Anything those branches used to trigger, such as saving the finished question set, has to be moved so it no longer depends on them.